**Suppose the archive or delete call goes through while a workflow run is still open in Claude Managed Agents. What becomes of the run?**

The two calls differ. When an archive succeeds on a Claude Managed Agents (beta) session with an open workflow run, it ends that run. When a delete succeeds, no `workflow_run` event is emitted to report that the session's runs ended, so code waiting for such an event will never receive it. Success isn't assured in either case: both calls might instead fail with a 400 error, including on an `idle` session. To avoid these outcomes, ask the agent to stop its runs with a `user.message`, or let every run end, and only then archive or delete the `idle` session.